A Team or Enterprise member may find that a project tied to a local folder runs Claude Cowork sessions only on desktop, or that computer use (Claude clicking, typing, and navigating the screen) doesn't work in a task begun with the **Cowork** option. Both restrictions apply on those two plans when the message box displays **Chat** and **Cowork** as separate choices, which marks the legacy Claude interface.